**Claude Opus 4.8 and Claude Fable 5.1 on Bedrock: open to a small account like mine?**

*Solo developer, and I may want other Claude models later.*

Yes, both are open to all Amazon Bedrock customers. So are Claude Fable 5, Claude Opus 4.7, Claude Sonnet 5 and Claude Haiku 4.5, which makes six models in that group.

Don't extend that to every Claude model, because Amazon Bedrock sets access criteria for each model individually. For a model outside those six, check its criteria under Amazon Bedrock model access in the AWS console. Region availability is a separate thing to check for Claude in Amazon Bedrock.